# Questions and answers: continuing a subagent in the Python Claude Agent SDK

**A subagent cataloged my API endpoints. Should a follow-up start a new one or resume it?**
Resume it when the question builds on the earlier analysis. A subagent is a separate agent instance, and a resumed one still has every tool call, result and piece of reasoning from its previous run, so it carries on instead of starting fresh.

**Where do I pass the agent ID?**
Write it into the prompt text. The `resume` option takes the session ID captured from the first query. With `AGENTS` holding the same agent definitions as that query:

```python
query(
    prompt=f"Resume agent {agent_id} and list the top 3 most complex endpoints",
    options=ClaudeAgentOptions(
        allowed_tools=["Read", "Grep", "Glob", "Agent"], agents=AGENTS, resume=session_id
    ),
)
```

**How do I obtain `agent_id`?**
While streaming the first query, inspect each `ToolResultBlock` in a message's `content` and search its text parts. The block's `content` may be a list or a single value, so normalize it first:

```python
parts = block.content if isinstance(block.content, list) else [{"text": block.content}]
for part in parts:
    if match := re.search(r"agentId:\s*([\w-]+)", part.get("text") or ""):
        agent_id = match.group(1)
```

The built-in `Explore` and `Plan` agents can omit this text, so use a custom agent or `general-purpose` for resumable work.

**Is the subagent's history part of the main conversation?**
No. Subagent transcripts are kept in separate files that persist independently of the main conversation, and `cleanupPeriodDays` is the cleanup period that applies to those files.